**A morning summary without asking every day**

Each day before her first showing, Anneke, a real estate agent, opens a chat and asks Claude to sum up what is ahead. She would rather glance at her iPhone and find the summary waiting.

Claude for iOS can make a Home Screen widget for this when she asks in a chat. The feature is in beta on the Pro, Max, and Ultra plans and needs the latest Claude app with iOS 26.4 or iPadOS 26.4 or later. For content such as a morning digest, Claude sets up a scheduled task that supplies the widget's content.

Anneke should budget for it. Every run of the scheduled task counts toward her plan's usage limits. Once she is past those limits, runs use usage credits if she has credits turned on.